A skill in Claude Code is a markdown file that holds knowledge, workflows, or instructions, and skills are the most flexible of Claude Code's extensions. There are two ways to bring one in: you invoke it with a command such as `/deploy`, or Claude loads it automatically when it is relevant. A skill also has two places it can run, either the current conversation or an isolated context provided by a subagent.